**Q: I've seen Claude Tag bug prompts end with "Done means CI is green and the PR links back here." Is that just politeness, or does it matter?**

It has a purpose. That sentence is a definition of done: it states the conditions under which the task is complete, which gives the Claude Tag session a finish line to measure its own work against. Here the two conditions are passing CI and a pull request that links to the Slack thread. In a full prompt it looks like this:

```text
@Claude in acme/data-pipeline, reproduce the bug in this thread, fix it, and open a draft PR. Done means CI is green and the PR links back here.
```